Work that stretches over several conversations can require Claude to keep the same context from one chat to the next. If those chats sit in one Claude project, the context can be written at the project level, where it applies to the chats in that project. Focused tasks benefit from the same approach. Both cases are where project instructions are especially useful.